The Code Modernization Playbook from Anthropic treats staffing difficulty as one signal that an organization may be ready to modernize its code. The signal is the challenge of hiring and onboarding engineers for legacy technologies. According to the playbook, when recruiting takes months and new hires require extensive training on obsolete languages, the cost of maintaining the status quo often exceeds what the modernization investment would cost. It lists this alongside heavy maintenance workload as evidence to weigh when assessing readiness.